**How do I pass my key when removing a workspace member?**

I'm new to the Claude API and writing my first cleanup script. I know the URL for removing someone from a workspace, but where does my API key go?

**Answer:** Put it in an `Authorization` header as a bearer token. The documented example for the Claude API's beta Delete Workspace Member endpoint authenticates this way:

```bash
curl https://api.anthropic.com/v1/organizations/workspaces/$WORKSPACE_ID/members/$USER_ID \
    -X DELETE \
    -H 'anthropic-version: 2026-10-21' \
    -H "Authorization: Bearer $ANTHROPIC_API_KEY"
```

`$ANTHROPIC_API_KEY` is a shell variable that holds your key. Notice the double quotes around the `Authorization: Bearer $ANTHROPIC_API_KEY` header: they let the shell substitute the key. The `anthropic-version` header contains no variable, so single quotes are fine there.